The developer of a nightly invoice-reconciliation job has registered a public key on an Okta service app and now needs the request that yields a token for the Claude API. With Workload Identity Federation, Anthropic exchanges an Okta-issued JWT for a short-lived access token. Under `private_key_jwt` authentication, the job posts four form fields to the issuer's `/v1/token` endpoint. In Python:

```python
import os
import httpx2

response = httpx2.post(
    f"{os.environ['OKTA_ISSUER']}/v1/token",
    data={
        "grant_type": "client_credentials",
        "scope": "anthropic.access",
        "client_assertion_type": "urn:ietf:params:oauth:client-assertion-type:jwt-bearer",
        "client_assertion": build_signed_client_assertion(),
    },
)
response.raise_for_status()
okta_token = response.json()["access_token"]
```

`build_signed_client_assertion()` is the developer's own function, which builds an RFC 7523 JWT signed with the Okta app's private key. The scope `anthropic.access` is an example, and whichever scope is sent must be granted to the app. The `access_token` field of the JSON response is the identity token to give the Anthropic SDK.